Customer ratings on helpfulness rose when compared with earlier experiences that did not use Claude. That finding, reported in an Anthropic customer case study, concerns explanations of federal taxes shown to people filing their returns. The company that saw the increase was Intuit, after it used Claude to power federal tax explanations in TurboTax.